You export a new LLM gateway address or token in your shell, start Claude Code, and it still uses a different value. One explanation is that the same variable is also defined in a settings file: when both places set it, the shell export loses and the settings-file `env` value is the one applied. To find out which base URL and which credential source are in effect, run `/status` inside the session.